`code_execution_20260521`, `web_search_20260318`, and `web_fetch_20260318` are tool versions that the Claude API began supporting on June 11, 2026. They belong to the code execution tool, the web search tool, and the web fetch tool, in that order. None of the three required a beta header. The code execution version disclosed the 90-second per-cell time limit in its tool description, while the search and fetch versions added the `response_inclusion` parameter.